**Q: I've just started on a ticket. I assume I can simply tell Claude Code to move it to In Progress through the Linear plugin?**

That's right. The Linear plugin, which connects Claude Code to Linear's issue tracking platform, can change an issue's status from a plain-language request. Its listing in the Claude plugin marketplace gives this example prompt:

"update the status of issue ABC-123 to In Progress"

Here ABC-123 is a sample issue ID, so you would replace it with the ID of your own issue, and In Progress is the status being set. Updating statuses is one of the plugin's listed capabilities, alongside creating issues, managing projects and searching across workspaces.